# UART-bridge boards and native-USB boards compared

The m5-onboard skill in Anthropic's cwc-makers plugin provisions two kinds of M5Stack ESP32 hardware. Some boards connect through a USB-UART bridge chip. Others (Cardputer, Cardputer-Adv, CoreS3) use the ESP32-S3's native USB interface, with no DTR/RTS bridge.

| | UART bridge | Native-USB ESP32-S3 |
|---|---|---|
| Vendor IDs that `detect.py` accepts | CH9102 `0x1A86`, Silabs CP210x `0x10C4`, FTDI `0x0403` | USB-JTAG `0x303A` |
| Flash speed | 460800 baud | 115200 baud with `--no-stub` |
| DTR/RTS hard reset | Works | Silent no-op |

Either way, `detect.py` filters the enumerated serial ports by these IDs and confirms the chip with esptool, while pyserial absorbs the per-OS port names (`/dev/cu.usbmodem*` on macOS, `/dev/ttyACM*`/`ttyUSB*` on Linux, `COMx` on Windows).

Both kinds are flashed by `flash.py` with `esptool write_flash 0x0 <image>`, and neither at 921600 baud. The skill reports that the CH9102 loses sync on `erase_flash` at that rate, and that native USB's stub-baud-bump path yields "Lost connection" mid-flash. It calls 115200 no-stub faster end to end because it never fails.

The hard-reset pulse is DTR=False, RTS=True, 100ms, RTS=False. Native-USB boards don't wire those lines to EN/GPIO0, so after an install the pulse leaves new files on disk and old code running. There, `install_apps.py` reboots with `mpy_repl.repl_reset()`, which sends `machine.reset()` through the MicroPython REPL.

The same wiring gap removes any software route into download mode, the ROM bootloader state used for flashing. The user has to hold GPIO0 low across a reset with BtnG0 and BtnRST. The skill tells Claude not to try `esptool --before default_reset` or pyserial's DTR/RTS, which do nothing there except hide the real prompt.